**Q: `discovery`, `explicit_url`, `inline`. No idea which to choose. Help?**

Those are the JWKS source options on a Workload Identity Federation issuer. The JWKS source tells Anthropic how to obtain the public keys that verify your identity provider's JWT signatures when workloads authenticate to the Claude API. Decide by how the provider publishes its keys:

- `discovery` is the default and suits any provider that serves `/.well-known/openid-configuration` at its issuer URL.
- `explicit_url` points Anthropic directly at a JWKS endpoint.
- `inline` lets you upload the key set yourself, for an issuer that is not reachable from the public internet, such as a private Kubernetes cluster.